**Case study: the overnight job that waited until morning**

A team scheduled an agent in Claude Managed Agents to tidy an issue tracker overnight through a connected MCP server. By morning almost nothing had been done. The session's events ended in `session.status_idle` with `stop_reason.type` set to `requires_action`.

Nothing had failed. The team had set no permission policy on the `mcp_toolset`, and MCP toolsets default to `always_ask`. Under that policy the session pauses on a tool call and remains paused until the client sends a `user.tool_confirmation` event. No client had been listening overnight.

Two remedies were discussed.

*Switch the toolset to `auto`.* The server would then evaluate each call from three things: the tool, the input given to it, and what the session contains up to that point. It would run the call, deny it, or pause it. Approvals would be fewer, but calls to a third-party service could run with no one reviewing them. The job could also still stop, because a call on which the server reaches no determination pauses just as under `always_ask` and needs the same `user.tool_confirmation` reply.

*Keep the default and move the job to working hours.* A reviewer would see each MCP call. When more than one call needed approval, the client could send all of the confirmations together in one `events` request:

```json
{ "type": "user.tool_confirmation", "tool_use_id": "sevt_tix7", "result": "allow" }
{ "type": "user.tool_confirmation", "tool_use_id": "sevt_tix8", "result": "allow" }
```

The tracker's owner had not asked for fewer approvals, which is the condition for leaving `always_ask` on an MCP toolset. The team chose the second remedy.